**Q: Honestly, I've been rewriting my Claude prompt all week and eyeballing the outputs. I never wrote down what "good" means and I have no tests. Should I keep iterating until it feels right?**

Pause the rewriting and build the foundation first. Prompt engineering for Claude presumes defined success criteria, empirical ways to test against them, and a first draft prompt, and whichever of these you lack should be established before you try to improve the prompt. You have the draft, so your gaps are the criteria and the tests. The Claude docs page "Define success criteria and build evaluations" gives tips and guidance on both. Return to your prompt after you have written the criteria and have a way to check Claude's outputs against them.